**Q: First MCP server here. It exposes a project folder as `file://` resources. Anything security-related I'm required to do with the paths clients send?**

Yes. The 2026-07-28 revision of the Model Context Protocol (MCP) specification stated that servers MUST sanitize file paths to prevent directory traversal attacks when serving `file://` resources. Directory traversal is an attack in which a crafted path reaches files outside the location you meant to expose, such as files beyond your project folder. The obligation sits with the server and is a MUST, not a recommendation, so sanitize each path before your server uses it to serve a `file://` resource.